# Troubleshooting: token exchange problems traced to a federation issuer

**Applies to:** workload identity federation in a Claude organization, managed through the beta Claude API.

A federation issuer is represented by a `BetaFederationIssuer` object, the same object that `POST /v1/organizations/federation_issuers` returns. It has `type: "federation_issuer"` and a tagged `id`, and it records an external identity provider that the organization trusts for the RFC 7523 jwt-bearer grant. When a workload's JWT is not being exchanged, compare the token with these fields.

**The `iss` claim differs from `issuer_url`.** The two values have to match exactly. Decode the JWT and compare them character by character.

**The issuer is archived.** Look at `archived_at`. Once it has a value, every rule that references the issuer rejects token exchange.

**The token lives too long or lacks a time claim.** `max_jwt_lifetime_seconds` is the largest permitted gap from `iat` to `exp`. The default is 3600 seconds, and the setting accepts values from 1 up to 176400 seconds, which is 49 hours. Both `iat` and `exp` are mandatory in an assertion, and a missing `iat` leads to rejection.

**Key polling is paused.** A timestamp in `jwks_polling_disabled_at` means that Anthropic's JWKS poller, which fetches the issuer's signing key set, has stopped polling this issuer after repeated fetch failures. Fix the upstream JWKS endpoint first. Then send this body to the issuer update endpoint with POST:

```json
{"jwks_polling_disabled": false}
```

That update may require a Console session if the issuer backs a rule with any scope other than `workspace:developer` or `workspace:inference`.